**Bundle Domain blocks in Claude Tag can be overridden**

A Bundle Domain is an entry in a Claude Tag Bundle that allows or blocks requests in the sessions that can use the Bundle. Bundles are attached to Slack channels or Slack workspaces. A block made with a Bundle Domain is not absolute: a Bundle attached closer to the channel can override it. Bundle Domains are created in the beta Claude Tag API with this request:

```http
POST /v1/organizations/claude_tag/bundles/{bundle_id}/domains
```